**`ai-search-referral-attribution`**

`ai-search-referral-attribution` is a skill in Automations.app's AI Search & SERP plugin on the Claude marketplace. It evaluates AI-answer visibility separately from three other measures: observable referrals, organic visits and conversions. The evaluation comes with clear attribution windows (the time spans within which an outcome is attributed), along with caveats about the denominator and about missing sources. The plugin contains 12 independent skills in total.